**Java developer here. `max_list_cost` isn't the name my Claude Managed Agents SDK uses. What's the cap field called, and must a new value exceed the old one?**

Java and PHP spell it `maxListCost`, while C# and Go use `MaxListCost`. All of them refer to `max_list_cost`, the budget cap of a Claude Managed Agents (beta) session, whose amount is in cents: "500" is $5. A replacement is not compared with the current cap, so it may be higher or lower. What it must strictly exceed is the list cost the session has already consumed. With a $20 cap and $6 consumed, for example, "1000" ($10) is a valid lower cap, but "600" is not, since it only equals the consumed amount.